Forty developers on Mei-Ling's team run the same scripted Claude Code job, each from their own account. As the platform lead, she would like those runs to get more out of the prompt cache across users, so that prompt content shared by everyone is reused more often.

Claude Code 2.1.98 added a flag for that goal, `--exclude-dynamic-system-prompt-sections`. It belongs to print mode, which is invoked with `claude -p`, and the changelog gives its purpose as improved cross-user prompt caching. Mei-Ling adds it to the command in the shared script:

```bash
claude -p --exclude-dynamic-system-prompt-sections
```

The flag was added to print mode specifically, and the developers need version 2.1.98 or later for it to be available.